"Agent Battle: Mine the most diamonds in 45 minutes," a workshop at Anthropic's developer conference Code w/ Claude 2026 San Francisco, was billed as a head-to-head agent build-off on a shared game harness. Each participant was to build an agent and submit runs. Scores and a live game feed were to stream to a leaderboard shown on the big screen, where the room could watch. The listing closed with the challenge, "Can you build the top-performing agent in the room?"